**Dates and links for an events calendar**

A community calendar reads event announcements and stores a day, a contact address and a sign-up link for each. The developer has been maintaining code that converts "next Friday"-style text and rejects half-written addresses after the fact.

With structured outputs in the Claude API, Claude's response is held to a JSON schema, and string fields in that schema can declare a format. Ten formats are supported: `date-time`, `time`, `date`, `duration`, `email`, `hostname`, `uri`, `ipv4`, `ipv6` and `uuid`. The calendar needs three of them:

```json
{
  "type": "object",
  "properties": {
    "day": {"type": "string", "format": "date"},
    "contact": {"type": "string", "format": "email"},
    "signup": {"type": "string", "format": "uri"}
  },
  "required": ["day", "contact", "signup"],
  "additionalProperties": false
}
```

If the calendar later records start moments or event lengths, `date-time` and `duration` come from the same list.